"Publish as artifact" in standalone Claude Design (claude.ai/design) produces pages that are artifacts in Claude. Because those pages live in Claude, their links aren't affected when the standalone version closes on December 14, 2026. Temporary public links are a different kind of link with a short life: they expire on their own in about an hour.